A bot joining a Zoom meeting typically has its video off, yet it needs audio on so it can hear. The Windows Meeting SDK join example in the Zoom plugin, part of Anthropic's `anthropics/knowledge-work-plugins` repository, expresses that choice in the join parameters before `Join(joinParam)` is called. On the `JoinParam4WithoutLogin` struct it disables video with `isVideoOff` and leaves audio enabled through `isAudioOff`:

```cpp
JoinParam4WithoutLogin& param = joinParam.param.withoutloginuserJoin;
param.isVideoOff = true;
param.isAudioOff = false;
```